**Worked example: triggering dropped thinking blocks in Python**

This program uses the Anthropic Python SDK with `claude-opus-5-6`, a model with preserved thinking. It breaks the prefix check (the rule that content before a thinking block stays as it was) by adding a system prompt on the last of three turns.

```python
import anthropic

client = anthropic.Anthropic()

user_turns = [
    "How many positive integers below 500 have exactly 6 positive divisors?",
    "How many have exactly 8?",
    "How many have exactly 10?",
]

messages = []
for turn, user_turn in enumerate(user_turns, start=1):
    messages.append({"role": "user", "content": user_turn})
    response = client.beta.messages.create(
        model="claude-opus-5-6",
        max_tokens=16000,
        thinking={
            "type": "adaptive",
            "block_binding": {"prefix_mismatch_behavior": "drop_block"},
        },
        system="Answer briefly." if turn == len(user_turns) else anthropic.omit,
        messages=messages,
        betas=["thinking-binding-controls-2026-08-01"],
    )
    messages.append({"role": "assistant", "content": response.content})
    thinking_blocks = sum(block.type == "thinking" for block in response.content)
    entries = response.input_transformations or []
    print(f"thinking blocks: {thinking_blocks}, entries: {len(entries)}")
    for entry in entries:
        if entry.type == "thinking_dropped":
            print(entry.type, entry.path, entry.reason)
```

A run in which every turn includes thinking prints:

```text
thinking blocks: 1, entries: 0
thinking blocks: 1, entries: 0
thinking blocks: 1, entries: 2
thinking_dropped messages.1.content.0 prefix_binding_mismatch
thinking_dropped messages.3.content.0 prefix_binding_mismatch
```

The first two responses have no entries, since nothing was dropped and nothing invalid was let through. The third reports both earlier thinking blocks as dropped, because the new system prompt sits before them. Each `path` gives the block's location exactly as the request sent it, which the position in the 400 error doesn't guarantee. The `input_transformations` array sits beside `usage`, and it is present because the call passes the beta.

Your totals may be smaller: under adaptive thinking, `claude-opus-5-6` can answer a turn without thinking. The math prompts were chosen to make it think, and the first printed line confirms that a block exists. With `"error"` as the behavior, request three fails with the 400 "bound to a different conversation" error.